**Q: I've got a subagent's thread ID in Claude Managed Agents. What's the Python call to print its text as it's written, and when do I stop reading?**

Call `client.beta.sessions.threads.events.stream` with the thread ID, the session ID and `event_deltas=["agent.message"]`. Preview text arrives in `ev.delta.content.text` on `event_delta` events. Stop on `session.thread_status_idle`, emitted when the child's turn finishes, or on `session.thread_status_terminated`. Deltas are best-effort, and the buffered `agent.message` that follows holds the complete content. You need `anthropic>=0.118.0` and the Managed Agents beta header.

```python
BETAS = ["managed-agents-2026-04-01"]
with client.beta.sessions.threads.events.stream(
    thread_id,
    session_id=session.id,
    event_deltas=["agent.message"],
    betas=BETAS,
) as thread_stream:
    for ev in thread_stream:
        if ev.type == "event_delta":
            print(ev.delta.content.text, end="", flush=True)
        elif ev.type in ("session.thread_status_idle", "session.thread_status_terminated"):
            break
```